# Incident write-up: a wrong tunnel ID on a Docker Compose MCP tunnel install

**Context.** An operator deployed an MCP tunnel stack for Claude Enterprise with Docker Compose, starting from a `.env` file copied from another tunnel's deployment directory.

**Symptom.** The setup component failed. It logged `init failed` along with the cause, as it does for any failure, and the cause was a 404 with `Tunnel not found`.

**Source of confusion.** The operator looked for `tunnel.id` among the Compose settings. The setup log uses the Helm chart's names even on Docker Compose, so they need translating:

| Name in the log | Location on Docker Compose |
| --- | --- |
| `tunnel.id` | `TUNNEL_ID` in `.env` |
| `tunnel.domain` | `TUNNEL_DOMAIN` in `.env` |
| A key of the `mcp-tunnel` Secret | A file in `data/` |

**Diagnosis.** An Owner opened the tunnel's page under **Organization settings > Tunnels** in claude.ai. The ID there differed from `TUNNEL_ID`, so the operator corrected `.env` and ran setup again, the normal step after correcting a cause unless the error's fix names a different one.

**Related cases for the runbook.**

- If the two IDs match and `Tunnel not found` still appears, the setup token belongs to another tunnel. Run setup with a new token.
- A 404 with any other message isn't resolved by comparing IDs. Use images that passed release verification, and check that any forward proxy passes the `anthropic-beta` header.
- `Each tunnel has its own domain` calls for comparing both the ID and the domain with the tunnel's page and correcting whichever is wrong. When both match, setup itself stored a wrong tunnel domain or ID, and that stored value has to be corrected.
- On Helm, the same log comes from this command:

```bash
kubectl -n mcp-tunnel logs job/mcp-tunnel-setup
```